A doctoral student studying classroom gestures wants the individual picture frames from a live video session so she can run her own analysis on them, rather than just watch the call. The raw video capture example for the Zoom Video SDK on Windows, part of the partner-built Zoom plugin in anthropics/knowledge-work-plugins, reduces this to three steps. First, she subscribes to a participant's video with `GetVideoPipe()->subscribe(resolution, delegate)`, where the delegate is her class implementing `IZoomVideoSDKRawDataPipeDelegate`. Second, frames arrive in that delegate's `onRawDataFrameReceived()` callback as `YUVRawDataI420` objects. Third, she either writes the Y, U and V buffers (one brightness plane and two color planes) to a file, or converts them to RGB.

```cpp
IZoomVideoSDKRawDataPipe* pipe = user->GetVideoPipe();
pipe->subscribe(ZoomVideoSDKResolution_720P, capture);
```

Each frame then lands in `onRawDataFrameReceived(YUVRawDataI420* data)` on `capture`.